**Linux as the platform for Zoom meeting bots**

Linux is the recommended platform for Zoom meeting bots in the meeting-bots guide of the Zoom plugin, the partner-built Claude plugin in anthropics/knowledge-work-plugins. The stated reason is that it is headless and server-side. Meeting bots are applications that join Zoom meetings as participants to record, transcribe or run AI processing. The guide rates both Windows and macOS as "Possible but not typical."